Templates and properties both figure in how Valuecase spaces, meaning digital sales rooms and onboarding spaces, are set up. For looking them up from a Claude conversation, `get_template` retrieves a template, `get_template_space_properties` retrieves a template's space properties, and `list_space_properties` lists space properties. All three tools are named in the Claude marketplace listing for the Valuecase App.